So that a business owner can decide whether to go ahead with a connection, Claude is told to state its findings before any building starts, keeping cost, effort and blocker to three lines. A sample report shows the pattern: the tool is available on Zapier, the owner's volume puts the work on Zapier's paid tier, and setup takes about twenty minutes on the owner's side. This reporting step is defined in `discovery.md`, a reference file of the build-connector skill in Anthropic's small-business plugin.